**What sends `axt-verify` to exit status `2`**

`axt-verify`, Anthropic's verifier for the Access Transparency transparency log (beta), reserves status `2` for usage and configuration errors. There are four causes: a flag is missing or malformed, `ANTHROPIC_COMPLIANCE_ACCESS_KEY` is not set, the API rejects the key with `401` or `403` before any checkpoint has verified, or the state file is unreadable or belongs to another origin. The key comes from the environment:

```bash
export ANTHROPIC_COMPLIANCE_ACCESS_KEY="<your Compliance Access Key>"
```